A research institute automatically clears idle Claude Desktop sessions after 45 days, but its long-term study team returns to conversations only once or twice a year. Team members have been reopening old sessions on a calendar reminder just to keep them from being deleted. The institute runs Claude Desktop in third-party mode, the only mode where these retention periods apply.

The administrator can exempt the team by setting all three retention periods to 3650 days, the top of the allowed 1–3,650 range, in those people's configuration:

| Key | Covers | Value |
| - | - | - |
| `chatSessionRetentionDays` | chats | `3650` |
| `taskSessionRetentionDays` | tasks | `3650` |
| `codeSessionRetentionDays` | Code sessions | `3650` |

All three keys are available since version 1.52386.0; before 19.28495.0 the task key is named `coworkSessionRetentionDays`. For Code, `cleanupPeriodDays` in Claude Code's managed settings, or under 2 in a user's own, can still delete conversations sooner.